**How chat content leaves the device**

*Chats in Claude Desktop on third-party (3P) are stored locally, so the model call is the only outbound path, right?*

No, Chat conversation content has several routes off the device:

- Inference requests to your configured provider
- Web search queries to your configured search backend, and web access that your egress configuration allows
- Sandbox network access
- Connector tool calls permitted by your `toolPolicy` configuration and the user's approvals
- Telemetry to your organization's own collector, if content capture is enabled
- Zip files that users export, if export is turned on, and any copy that the administrator makes
- Memory dumps that Windows Error Reporting can upload
- The hooks and mods of a plugin that the conversation loads, which receive prompts and tool results